After updating Claude Code, a game studio's tools programmer notices that his asset server disconnects whenever it returns a very large scene export. Small replies work fine. The server is an MCP (Model Context Protocol) server that talks to Claude Code over WebSocket.

The cause is a size limit. Claude Code 2.1.295 (October 8, 2026) changed WebSocket (`ws`) MCP servers so that a message over 16 MiB is no longer parsed and closes the connection. An oversized message therefore costs him both the reply and the connection.

Moving the server to a different transport does not help, because the other MCP transports already had the same 16 MiB limit. He changes the server so that each message stays at or under 16 MiB, for example by returning the export in smaller parts.